The matter-workspace skill of the employment-legal plugin, in Anthropic's claude-for-legal repository, gives every matter a folder named after its slug (short name):

```
~/.claude/plugins/config/claude-for-legal/employment-legal/matters/<slug>/
├── matter.md
├── history.md
├── notes.md
└── outputs/
```

`matter.md` records the client, counterparty, matter type, key facts and overrides. `history.md` is a dated log of events, decisions, drafts and reviews. `notes.md` holds free-form working notes, and `outputs/` is an optional subfolder for skill outputs produced for that matter.